**CSS pixels, percentages and physical pixels on a Zoom Layers canvas**

When a Zoom app places or sizes something with the Layers API, the way a value is written decides its unit. Raw physical pixels are given as a bare number, for example `1280`. CSS reference pixels take a string ending in `px`, like `"100px"`, while a share of the container or view takes a string ending in `%`, like `"50%"`. The Zoom plugin's Layers API reference in anthropics/knowledge-work-plugins names the type that allows all three `PixelValue`.

```typescript
type PixelValue = `${string}px` | `${string}%` | number;
```